**How to update a Claude Tag Bundle after a repository moves to another GitHub organization**

Situation: `acme/mobile` was transferred and is now `acme-apps/mobile`, and your saved write access list still says `acme/mobile`. These steps use the Claude Tag API (beta, Claude Enterprise organizations only).

1. **Read before you write.** Call Get Bundle Repositories and compare the result with your copy. Update Bundle Repositories treats an entry as *added* when a current read doesn't return it in the same list. A name seen only in an earlier read is added, and so is `acme/api` when it narrows `acme/*`.

2. **Check that added entries qualify.** Each must belong to a connected GitHub organization. For an entry that names a single repository, the GitHub App must also reach that repository.

3. **Recognize the error if a former name slips through.** A transfer to another connected GitHub organization can return `400` with `repository_renamed`, the error that a plain repository rename returns. The `error.details.current_names` field then maps each former name to its current one, so correct the list and resend it. A renamed GitHub organization is a different case: its former `owner/*` entry returns `repository_not_available`.

4. **Don't rely on the error.** If another repository has since taken `acme/mobile` and you're allowed to add it, the API accepts the name, granting access to that repository.

5. **Know what gets stored.** The Bundle keeps each repository's name from the last change to its list, and that stored name affects when a former name is accepted. A request that changes nothing doesn't refresh it. Neither does a request that only removes entries, if your organization stores data outside the US or uses, might use, or couldn't be checked for a customer-managed encryption key (CMEK).